Chronograph LP is a plugin listed in the Claude marketplace. It provides portfolio monitoring and analytics for private capital LP teams, where LP stands for limited partner, the investor in a fund. The plugin covers four areas of work: cashflow forecasting, commitment pacing, look-through exposure scans and preparation for meetings with a GP, the fund manager. Each of these runs against the user's own Chronograph data.